**My Claude app takes screenshots in and produces files out. I'm setting up an eval with `/claude-api build-eval` and would love to actually see those in the report. How do I get them in there?**

Save the images, screenshots or generated files as sidecar files, meaning separate files stored alongside the eval's results. Then reference them through the structured `attachments` slot, which lets the eval report show them inline.

Where the reference goes depends on direction. For inputs, such as the screenshot your app receives, use `attachments` on that case's row in `results.jsonl`, the file with one JSON object per case. For outputs, such as a file your app generated, use `attachments` on the relevant turn in the case's transcript, `traces/<id>_rep<k>.json`.